Once the settings file has its allowed hosts and authorization servers and the host entries are checked, the operator restarts all self-hosted Claude Managed Agents servers. This is the last server-side step for workload authorization grants, the beta way to get each agent an OAuth access token. Read the log of each server, not just one, and confirm three items: your `mcp.allowed_hostnames` list, the message `workload authorization grants are signed`, and the message `cma-server listening`.